Preserved thinking is the name for the checks that decide whether Claude can use thinking blocks sent back from earlier turns. A thinking block is the part of a response that holds Claude's reasoning before its answer, and developers return these blocks so that Claude keeps that reasoning. The topic matters when history is edited: a change to the system prompt, the tools, or earlier messages can make later thinking blocks invalid.